A `release_notes` value of `null` on a version in the Claude Platform Plugins API gives you nothing to compare with your upload. If you are relying on that field to recognize your own work after a failed upload, treat the plugin or version as not yours. The same rule covers any other reason that leaves you unable to tell where the plugin or version came from. After Create a version, for example, finding no version that is yours means you send the upload again.